**Q: I'm new to Zoom Contact Center on iOS and I keep seeing `ZoomCCInterface.h` mentioned. My guess is that it comes in the SDK download itself. Is that right?**

A: Yes. According to the iOS reference map in the contact-center skill of the Zoom plugin for Claude (a partner-built plugin in Anthropic's knowledge-work-plugins repository), the SDK headers are packaged in the iOS SDK zip, and `ZoomCCInterface.h` is the header it names. The map treats those headers as one of two primary references for the Zoom Contact Center iOS SDK's API. The other is the web reference at https://marketplacefront.zoom.us/sdk/contact/ios/index.html.